**Reference: the 21 tools of the Conquest MCP Server**

The Conquest MCP Server, which brings Conquest's financial advice engine to Claude, provides 21 tools. Sorted by their names, they fall into five groups.

| Group | Count | Tools |
|---|---|---|
| Creating, updating, listing and searching plans | 4 | `create_plan`, `update_plan`, `list_plans`, `search_plans` |
| Retrieving plan information | 7 | `get_plan_data`, `get_plan_goals`, `get_plan_insights`, `get_plan_kpis`, `get_plan_portfolios`, `get_plan_projected_values`, `get_plan_strategies` |
| Strategies | 5 | `apply_strategy`, `get_strategy_suggestions`, `get_strategy_annotations`, `set_strategy_enabled`, `update_strategy_settings` |
| Plan authoring | 3 | `get_plan_authoring_context`, `get_plan_authoring_current_data`, `get_plan_authoring_entity_instructions` |
| Other | 2 | `get_conquest_context`, `get_service_health` |

The retrieval group is the largest. Each of its seven tools begins with `get_plan_` and ends with the thing that it retrieves: data, goals, insights, KPIs, portfolios, projected values or strategies. The three authoring tools share the longer prefix `get_plan_authoring_`, which sets them apart from the retrieval group.

Fourteen of the 21 names start with `get_`. The remaining seven are `list_plans` and `search_plans`, which locate plans, and `create_plan`, `update_plan`, `apply_strategy`, `set_strategy_enabled` and `update_strategy_settings`, whose names carry verbs of change.

One pair of names is easy to confuse. The tool `get_plan_strategies` belongs with the plan-retrieval tools, and `get_strategy_suggestions` belongs with the strategy tools.